**Our SOC organizes everything by MITRE ATT&CK. Does anything report Claude Enterprise findings in that framework?**

Reco does. It monitors Claude Enterprise for AI security threats, posture risks, and identity anomalies, ingesting activity logs and conversation data through the Claude Compliance API, the interface that feeds Claude activity to security platforms. From that data, Reco detects MCP server abuse, permission escalations, and unauthorized access. The violations it surfaces are mapped to MITRE ATT&CK, OWASP LLM Top 10, and more.

Before Reco can ingest anything, the Primary Owner of your Claude Enterprise organization has to enable the Compliance API, since that step is restricted to that role.